**Before staff connect to an MCP server**

A server that works on a developer's computer isn't ready for real users yet. Consider what could go wrong with an MCP server that lets Claude book meeting rooms. It might accept an impossible hour, take bookings from someone who isn't permitted to make them, let one caller reserve all the rooms, or relay a room name that carries instructions to Claude. Each problem has a matching safeguard: input validation, access control, rate limiting of tool calls and output sanitizing. All four are required of every server by the MCP specification.